Grab's Merchant AI Assistant is deployed across diverse regional markets, and Anthropic's case study presents this as a demonstration of Claude's multilingual capabilities, without naming a model version. Its illustration pairs two merchants: a small vendor in Bangkok and a large restaurant chain in Jakarta. The vendor receives the same quality of advice as the chain, and each gets it in their preferred language.